A nightly job that pulls a month of Claude API costs ran fine for a long time at a fast-growing tutoring company. Now it fails with HTTP 400, and the on-call engineer's retries return the same failure.

The job calls the legacy Get Cost Report endpoint, `GET /v1/organizations/cost_report`, with `limit=31`. In the response body, `error.details.error_code` reads `report_page_too_large`. That code means the requested page of the report has more usage than one page can hold. The fix is to send a lower `limit`, which caps the number of daily buckets per response, and page through the rest:

```bash
curl -G https://api.anthropic.com/v1/organizations/cost_report \
    -H 'anthropic-version: 2026-10-21' \
    -H "Authorization: Bearer $ANTHROPIC_API_KEY" \
    -d 'starting_at=2025-08-01T00:00:00Z' \
    -d 'limit=3'
```

While `has_more` is true, he passes `next_page` as `page` in the next request. New integrations should use `GET /v1/organizations/analytics/cost`.